PanOS MCP, the Claude marketplace plugin for Palo Alto Networks PA-Series firewalls and Panorama, lists a set of networking tools on its marketplace page:

```
get_interfaces
get_zones
get_routing_table
get_arp_table
get_vlans
get_dhcp_leases
get_dns_proxy
get_static_routes
add_static_route
delete_static_route
```

The last three deal with static routes, and two of those carry `add_` and `delete_` prefixes in place of `get_`.